**Conversation A logged 60 prefix mismatch entries and conversation B logged 2. Is A's bug thirty times worse?**

Possibly each has exactly one break. Under preserved thinking on the Claude API, a replayed `thinking` block fails the prefix check when the conversation before it was edited, and that stale block fails again on every later request. An early break in a long conversation therefore piles up entries, and an entries-per-request figure only rises with conversation length.

Report the number of conversations that had a first break and the turn where it happened. While `prefix_mismatch_behavior: "drop_block"` (part of the `thinking-binding-controls-2026-08-01` beta) is on, also count, per session, the responses whose `input_transformations` holds a `prefix_binding_mismatch` entry.